**Design note: the credential for a nightly organization report**

*Goal.* A scheduled job gathers token usage, cost, rate limits, Claude Code productivity and the IP allowlist for one Claude Console organization. The scheduler has no identity provider.

*Choice.* We use a Console Admin API key. It is the credential intended for automated jobs without an identity provider and for tools that take only a key. It is a stored secret, and it belongs to the organization, not to the admin who creates it.

*Coverage.* The key manages the Console organization in which it was created. Our job uses these APIs:

| Data | API |
| --- | --- |
| Token usage and cost | Usage and Cost Analytics API |
| Organization rate limits | Rate Limits API |
| Claude Code productivity | Claude Code Analytics API |
| IP allowlist | Admin API endpoints, in beta |

*Reach beyond the report.* A Console Admin API key offers no scopes to pick from, so we can't narrow it to reporting. Whoever holds it can also call the Admin API (members, invites, workspaces, Developer API keys), set workspace limits through the Rate Limits API, and call the legacy Usage and Cost API. It reads organization-wide events in the Compliance API Activity Feed if the Compliance API was enabled before the key was created. If it is created while the Safety Cases API is available to us, it can read and respond to our Safety Cases too, and that access can't be dropped.

*Handling.* We limit who can create and hold the key.